**Q: Our GPU nodes can't reach the internet. What network access does a Binder Gauntlet run actually need, and does anything leave the machine?**

The design and prediction tools need none. Anthropic's guide to the `binder-gauntlet` skill says that the run requires no network access from the tools, as long as you fetch the target files and the model weights in advance. On a cluster, you bake the weights into the container image.

The Claude Code session that drives those tools is different. It still sends what it reads to the model service, so a Binder Gauntlet run is offline only on the tool side.